**I think I've finished configuring SSO for the console on our self-hosted Claude Managed Agents server. How do I confirm that it worked?**

Open the console and sign in; that is the check. The console has no hostname of its own to look up, because the server serves it at the address that your applications already use for the API. If they call `https://cma.example.com`, browse to:

```
https://cma.example.com/
```

Click **Continue with SSO** and authenticate through your identity provider. Getting in shows that the setup works. If the page reports that logging in isn't set up on this server, the administrator's sign-in setup isn't done yet.